**We run a homegrown telemetry backend. Would it be a valid target for Claude's OpenTelemetry traces, or must we choose from a fixed vendor menu?**

A homegrown backend qualifies as long as it accepts OTLP, the OpenTelemetry Protocol. Claude's OpenTelemetry traces can go to any platform that takes OTLP. Anthropic names 19 partners, among them Datadog, Grafana Cloud and Langfuse, and those 19 belong to the set of valid destinations without marking its boundary.

One detail affects how readable the data is once it arrives. The Claude API and the Anthropic SDK label their spans (the individual steps in a trace, such as a model request or a tool use) with attributes from the GenAI semantic conventions. A platform that supports those conventions can recognize the spans without extra setup.